`max_tokens` on Claude Opus 5.6 counts thinking tokens, even when the thinking content isn't returned, so the limit must leave room for them. For agentic coding, use 128,000 tokens, the model's maximum. For other work with the effort parameter at `xhigh` or `max`, begin at 64,000. Stream the response when the limit is this large. The field is `maxTokens` in Java and PHP, and `MaxTokens` in C# and Go.